Samuel keeps a spreadsheet of every integration his game studio runs, with a column for the workspace that owns each one. One webhook will not fit: no workspace seems to own it, and he has been typing "unknown" in the cell.

The webhook is an organization webhook endpoint. In the Claude API, the `BetaOrganizationWebhookEndpoint` object is a webhook endpoint that belongs to the organization itself rather than to one of its workspaces, so the right entry in his owner column is the organization.

Samuel can fetch the object by ID with `GET /v1/organizations/webhooks/{webhook_endpoint_id}`. The feature is in beta and requires the header `anthropic-beta: webhooks-2026-10-07` on every request. Requests return `404` without the header or until Anthropic turns the feature on for the organization, and organizations with HIPAA readiness enabled cannot use it.